# Claude Tag on-call: what it is and how it works

Claude Tag on-call, offered on the Team and Enterprise plans, makes Claude a participant in incident response in Slack. Claude either keeps an eye on monitoring tools and reports what it sees, or enters incident channels and investigates with the people there. The human rotation stays in place: a team goes on running its own on-call schedule, and Claude works next to whichever person holds the shift.

## Two modes of work

Setup presents two options. An organization can turn on one of them or both.

- **Watch your alerts** has Claude observe the monitoring tools and post its findings to a channel the team chooses.
- **Join incident channels** has Claude enter the selected incident channels and investigate alongside the team. Nobody needs to tag Claude first.

## The Access bundle underneath

An organization's on-call is an Access bundle, a package holding the connections, repositories, and skills that Claude draws on for incident work. Running setup is what creates this bundle, and it then attaches to the channels chosen during setup. Routines scheduled in those channels run alongside the bundle. A morning incident digest is one example of such a routine.

## Cost

Whatever on-call work Claude does is charged to the organization as usage. An organization that wants a ceiling on that cost can set a monthly spend limit.